An archive for the agent and deletion for the memory resources is what remains after a teardown of Claude Managed Agents on Amazon Bedrock with the Anthropic Terraform provider. The archiving is permanent and is how `terraform destroy` handles `anthropic_beta_bedrock_agent`. Deletion is how it handles `anthropic_beta_bedrock_memory_store` and `anthropic_beta_bedrock_memory`. Two of these types, the agent and the memory store, carry deletion protection, so the plan for such a destroy fails as long as `deletion_protection` is on for either of them.